**Which Claude for Manufacturing skill depends most on a CMMS link**

A plant that has not connected its CMMS (computerized maintenance management system) is in the default state for machine diagnosis in Claude for Manufacturing, because connections to Limble or another CMMS are added through `custom-connector`. In that state, the maintenance export becomes the input that gets read. Within the plugin, which Anthropic publishes in anthropics/claude-plugins-official, the skill that names itself as the most affected by a missing CMMS connector is `breakdown-diagnosis`.